**Q: I just cloned `anthropics/single-agent-loop-kit`. Is there any sample output I can look at before paying for my own run?**

Yes. The directory `examples/support-desk/example-run/` holds a real run of the kit's runbook on the Tamberwick Home support desk, a made-up retailer's system of a router plus six subagents. The run covers a baseline, meaning the system as it started, and the first fold, in which the returns subagent's work was moved into the main agent. Anthropic keeps it in the repository so that users can see what the kit produces before spending anything.

Timing matters, though. Do your own audit of the example first and open this folder afterwards, because the plan stored there gives away the verdict for each subagent.